**Registering Claude, the embedding model and a chunk size of 512 in LlamaIndex**

Once a Claude LLM object and an embedding model exist, LlamaIndex has to be told to use them, and the chunk size has to be chosen. The Claude Cookbook's March 1, 2024 Python notebook "RAG pipeline with LlamaIndex" does all three in one place, ahead of loading and indexing data. Here `llm` is Claude Opus 5.5 and `embed_model` is `BAAI/bge-base-en-v1.5`:

```python
from llama_index.core import Settings
Settings.llm = llm
Settings.embed_model = embed_model
Settings.chunk_size = 512
```

That single place is the LlamaIndex `Settings` object from `llama_index.core`.